**I've got a small project of roughly 600 files, with subfolders. Will it all fit in one Claude Managed Agents session if I mount each file?**

Not as individual mounts. A Claude Managed Agents session (beta) supports a maximum of 500 files, so 600 entries exceeds the limit.

Below that ceiling, you mount several files by adding one entry per file to the `resources` array at session creation. Each entry names its own `file_id` from the Files API and its own `mount_path`. Subfolders are fine, as the nested path in the last line of this Python example shows:

```python
resources = [
    {"type": "file", "file_id": "file_abc123", "mount_path": "/data.csv"},
    {"type": "file", "file_id": "file_def456", "mount_path": "/config.json"},
    {"type": "file", "file_id": "file_ghi789", "mount_path": "/src/main.py"},
]
```

Parent directories are created automatically.